Adspirer Retail Ads, a plugin for Claude, includes performance reporting for Amazon Ads and Walmart Connect retail media. According to its listing in the Claude plugin marketplace, it reports on four measures: ACoS (advertising cost of sales), ROAS (return on ad spend), spend and attributed sales. The plugin operates through Adspirer's hosted Retail Ads MCP server.